A one-to-one DM with Claude Tag, Claude's presence in Slack, runs the same engine as a channel session, but on your own claude.ai account and with your own claude.ai connectors. The session reaches whatever your account is connected to, and the work is attributed to you. Pull requests are the exception: the Claude GitHub App authors them from DMs as well. One-to-one DMs are best for personal tasks that use your own data.